**Why a new request to Claude starts with no memory**

A developer might send two requests in a row and expect the second to build on the first. It does not, because nothing from the first exchange was saved. No messages are retained between calls, whether they came from the user or from Claude. This is how the Anthropic API works: every call to Claude stands alone, and the only conversation Claude sees is the one contained in the current request.